**Q: Our teams use Claude Code on several clouds. Does the default model come out the same on all of them?**

Not quite. With no model set, Claude Code's `default` depends on the provider:

- **Claude Platform on AWS, Claude Models on Google Cloud (Anthropic managed), and Google Cloud's Agent Platform:** the default is Opus 5.6.
- **Amazon Bedrock:** the default is Opus 5.6, but you get an earlier Opus on Mantle or in a region that keeps an older version.
- **Microsoft Foundry:** the default is Sonnet 5.6 rather than an Opus model.
- **Claude apps gateway:** the default is whichever Opus or Sonnet version the gateway sets.

Each team can run `/status` inside a session to see which model it is on.